Olga handles integrations for a trade association that holds committee meetings and monthly webinars on Zoom. Her server has to be told whenever a live media stream begins or ends, and she has not yet created the app that makes this happen.

For meetings and webinars, the Realtime Media Streams (RTMS) quickstart in the Zoom plugin for Claude gives these steps:

1. Go to marketplace.zoom.us and click Develop → Build App.
2. Choose General App → User-Managed.
3. Under Features → Access, turn on Enable Event Subscription.
4. Click Add Events, search "rtms", and select `meeting.rtms_started` and `meeting.rtms_stopped`.

Two more events, `webinar.rtms_started` and `webinar.rtms_stopped`, are added only if webinars are used. Olga's association runs webinars, so she selects all four. The quickstart's remaining step for this app is adding RTMS scopes under Scopes → Add Scopes.